While reviewing the tests for a product-description generator on the Claude API, a developer files five tickets and moves on. Weeks later all five are still open, although each needed only a few lines.

An eval audit should offer to fix as well as flag. Where a finding is a small change, the auditor makes it. Typical small changes are:

- **Add a `status` field**, for example so errored runs can be told apart from wrong answers.
- **Pin a seed**, fixing the value that drives random choices.
- **Normalise before comparing** an output with its expected answer.
- **Randomise A/B**, varying which of two compared outputs takes which position.
- **Re-draw the split** between train and test cases, at random and never by baseline score.

The developer reopens the tickets, matches each to one of these changes, and submits the edits along with the findings for the eval's owner to review.